**Could someone paste a working Python `resources` list for a Managed Agents session with two GitHub repos? I can't tell whether the token goes in once or per repo.**

Per repo. In Claude Managed Agents, which is in beta under the `managed-agents-2026-04-01` header, every `github_repository` entry has its own `url`, `mount_path` and `authorization_token`:

```python
resources = [
    {
        "type": "github_repository",
        "url": "https://github.com/org/frontend",
        "mount_path": "/workspace/frontend",
        "authorization_token": "ghp_your_github_token",
    },
    {
        "type": "github_repository",
        "url": "https://github.com/org/backend",
        "mount_path": "/workspace/backend",
        "authorization_token": "ghp_your_github_token",
    },
]
```

Pass this list as `resources` to `client.beta.sessions.create()`. The `mount_path` is the directory under `/workspace` that the repository is cloned into. The `authorization_token` is the GitHub token used to clone and push; use a fine-grained personal access token with the minimum permissions required.